**`distinct_skills_used_count` came back null in my Claude Enterprise Analytics API results. Can I just coerce it to 0?**

Don't, because `null` and zero say different things. The per-product metric objects, such as `chat_metrics`, can contain individual fields set to `null`, and that means the value is not available. It doesn't mean that nothing was used. Your field is a known case: when you filter user activity by project, `distinct_skills_used_count` inside `chat_metrics` is `null`. Writing 0 there would report no skill use when the API simply gave no figure. Store it as missing and leave it out of averages. The Claude Enterprise Analytics API reference marks which fields can be `null`.